**Can I change only the model name when retrying a refused request?**

*Question:* My first model accepted the request's parameters before refusing it. Doesn't that mean the second Claude model will accept them too?

**Answer:** It doesn't. When your own code resends a request after `stop_reason: "refusal"`, the second model validates it as usual, just as it would any other request. Passing validation on the first model earns no exemption, so the settings have to fit the model receiving the retry.

If you fall back from `claude-haiku-5-5` to `claude-sonnet-5-5`, check that what you send is valid for Claude Sonnet 5.5. Anthropic's Claude API documentation lists what to check under "Settings to change in your own retry".